**Where the ai-governance-legal Plugin Keeps Matter Data**

The matter-workspace skill of the ai-governance-legal plugin, in Anthropic's claude-for-legal repository, stores each client engagement (a *matter*) as a folder named by its slug, a lowercase, hyphenated identifier such as `acme-msa-2026`. All of the data sits under one directory:

```
~/.claude/plugins/config/claude-for-legal/ai-governance-legal/
├── CLAUDE.md
└── matters/
    ├── <slug>/
    │   ├── matter.md
    │   ├── history.md
    │   ├── notes.md
    │   └── outputs/
    └── _archived/
        └── <slug>/
```

At the top, `CLAUDE.md` holds the practice-level profile. It also records which matter is active: the `Active matter:` line under `## Matter workspaces` is the single source of truth, and no separate state file exists. The `switch` subcommand edits that line, and the `none` subcommand sets it to `none — practice-level context only`.

Inside a matter folder, each file has one job. The client, counterparty, matter type, key facts and overrides go in `matter.md`. Events, decisions, drafts and reviews are logged by date in `history.md`. Free-form working notes belong in `notes.md`, and the optional `outputs/` subfolder collects skill outputs for that matter.

Closed matters live in `matters/_archived/<slug>/`, where they are readable but not active. They arrive there through the `close <slug>` subcommand, which moves the folder and records the close date in `history.md`. Nothing is deleted, because closed matters must stay readable for retention and conflicts purposes. Archived names still count as taken: before creating a matter, `new <slug>` checks both `matters/<slug>/` and `matters/_archived/<slug>/`, and the user is asked for another slug if either one matches.